**Q: I saw something called the Xsolla AI Toolkit in the Claude marketplace. What is it?**

The Xsolla AI Toolkit is a plugin listed in the Claude marketplace on claude.com. Its listing describes it as an Xsolla agent skills toolkit: a set of guided, end-to-end workflows for working with Xsolla. Those workflows cover seven areas, which are merchant setup, catalog design, Login (also called NewID), Pay Station, webhooks, storefront build and shop branding. According to the listing, the toolkit does this work by calling Xsolla REST APIs directly. The marketplace page offers an "Add to Claude" link for adding the plugin.